**Oversized prompts when Claude Code runs on Amazon Bedrock**

On Claude Code versions older than v2.1.217, a Bedrock session that outgrew the model's context window got no help from compaction. Auto-compact did not start, and a manual `/compact` ended in the very error it was meant to clear. The cause was that Claude Code did not recognize how Amazon Bedrock phrases the condition. From v2.1.217 on, it treats the Bedrock message as equivalent to `Prompt is too long`. The message in question is `Input is too long for requested model.`